When a prompt holds both a picture and a question, a vision-capable Claude model such as `claude-opus-5-6` does its best work if it gets the picture first. The same principle applies to text-only prompts, where putting a long document before the query improves results. A use case that needs pictures after or between passages of text can keep that layout and still get good performance. Where there is a free choice, use the image-then-text structure.